Aisha runs event logistics for a nonprofit. Vendor confirmations, permits and volunteer sign-ups are all pending at once, and she usually notices a late item only when someone complains.

What she needs is a regular check, one type of routine in Claude Tag. Routines are recurring work that Claude runs on a schedule and posts in the channel. In a regular check, Claude reviews what is pending, flags anything overdue or at risk, and surfaces patterns that matter.

She asks for it once:

```
@Claude every Tuesday at 10am, review what is pending in this channel, flag anything overdue or at risk, and point out any patterns that matter. If there is nothing to flag, post nothing.
```

Each Tuesday, Claude goes through the open items and posts in the channel when something needs flagging.